An office administrator asked Claude to explain a spreadsheet of building energy readings. The explanation looks polished, but he knows little about heating systems and cannot tell whether it is correct. He assumes that the trouble is peculiar to him.

His difficulty matches a finding in "Anthropic Education Report: How people check Claude's work", based on answers from 129 Claude Academy participants. According to the report, lack of domain expertise, meaning knowledge of the subject at hand, is the biggest barrier to checking Claude's work. The same report finds that checking usually means verifying against something external, so the administrator might take the explanation to the building's technician. He can read the report in Claude Academy's "Collaborating with AI" collection.